**When your model cannot take appended system messages**

Not every Claude model accepts a system-role message in the middle of a conversation. Without that support, updating instructions or tools means editing them in place and accepting prompt cache invalidation from the edited level onward: a tool edit invalidates tools, system and messages caches, while a system prompt edit invalidates system and messages caches. The alternative is migrating to a model that has the feature. One model where this choice arises is Claude Sonnet 5, on which mid-conversation system messages (`{"role": "system"}`) are not available.